**What a breakout agent can be assembled from**

Twelve options are on offer to a participant who is choosing parts for an agent in Anthropic's Agent SDK workshop. Six are sub-agents, named `researcher`, `summarizer`, `classifier`, `verifier`, `writer` and `procedure_runner`. The other six are tool categories, named `schedule`, `knowledge`, `support`, `ops`, `code` and `memory`. Together they make up the component library, or toolbox, for the breakouts in `02-breakouts`.